If one customer of a Claude API reseller triggers a safety enforcement action, can that action apply to the customer and not to the reseller's whole organization? It can when the requests were attributed to that customer; traffic sent without a profile isn't linked to any customer. Platforms, gateways and resellers get this attribution by registering every end customer once as a user profile through the `/v1/user_profiles` endpoints.